**Q: I want logging around every browser action, and later maybe to proxy everything to a remote browser. Do I wrap each method?**

There is one hook for that. In a driver for the beta browser toolset (`browser_toolset_20260801`) in the Anthropic TypeScript SDK, override `execute(ctx, name, input)`. Call `super.execute(...)` inside it to run your code around every call, or leave out `super` to forward every call to a remote browser.

Mind the ordering: `execute` runs after the policies (`urlPolicy` and `filePolicy`) and after `confirm`. An input you modify there is not checked by anything. Overriding `execute` also marks every member as served, so disable the ones you don't serve in `configs`.